**Q: I just ran Step 4 of the clinical-trial-protocol skill from Anthropic's healthcare plugin and I'm poking around the waypoints folder. What should be new in there, and what only got edited?**

Step 4, Clinical Protocol Operations and Statistics, creates two files and updates two others.

The new files are `waypoints/04_protocol_operations.md`, which holds Sections 8-11 of the protocol, and `waypoints/02_sample_size_calculation.json`, which holds the sample size calculation results.

The updated files are `waypoints/02_protocol_metadata.json` and `waypoints/intervention_metadata.json`. Both mark step 4 as complete, and the protocol metadata also gains a `waypoint_files` object that tracks the protocol section files. The foundation file from Step 2 and the intervention file from Step 3 already exist from earlier phases.